# Troubleshooting: problems after adding `pricing` to a Claude apps gateway

The `pricing` block in `gateway.yaml` makes the Claude apps gateway meter spend at your rates rather than list price. If a new or edited block causes trouble, work through these checks.

**The gateway rejects `pricing` as an unknown key.** The server is running a Claude Code version earlier than v2.1.227. Those versions refuse the key at boot, so upgrade the server.

**The file has no `admin:` block.** `pricing` depends on one. The alternative is a `managed:` block with one or more policies, and that only counts on v2.1.268 or later.

**Boot fails after a second override row was added.** Look in `pricing.overrides` for two rows that share an upstream (the named inference destination) and name the same model. Different spellings don't avoid the failure: `claude-sonnet-4-6` and `us.anthropic.claude-sonnet-4-6` are one built-in model, so listing both for one upstream stops the gateway. Delete one of them.

**A row is missing a rate.** Every row needs five: `input`, `output`, `cache_read`, `cache_write_5m` and `cache_write_1h`. The sole exception is the legacy `cache_write` key, which supplies whichever cache write rate you left out.

**The row uses `cache_write_5m` and `cache_write_1h` on an older server.** Before Claude Code v2.1.334, use `cache_write` instead of those two keys.

**Haiku 5.5's row has a `long_prompt` block.** Long-prompt rates also need v2.1.334 or later. Confirm the version, then confirm the block contains `above_prompt_tokens: 100000` along with `input`, `output`, `cache_read`, `cache_write_5m` and `cache_write_1h`.